**Q: It looks like updating a session resource in the Managed Agents API is a POST, the same verb as adding one. Is that really how it works?**

Yes. The Claude Managed Agents beta Sessions API uses `POST` for both operations, and the path tells them apart. Adding goes to the session's resources path, while updating goes to the path of one resource, identified by `{resource_id}`.

```
POST   /v1/sessions/{session_id}/resources
GET    /v1/sessions/{session_id}/resources
GET    /v1/sessions/{session_id}/resources/{resource_id}
POST   /v1/sessions/{session_id}/resources/{resource_id}
DELETE /v1/sessions/{session_id}/resources/{resource_id}
```

In order, these endpoints are Add Session Resource, List Session Resources, Get Session Resource, Update Session Resource and Delete Session Resource. A `GET` on the shorter path lists the session's resources, and a `GET` on the longer path retrieves a single one.